Your product lets end users send Claude open-ended prompts and receive open-ended output, and you keep the encryption key and safety data bucket yourself. In that case each customer has to qualify individually, and onboarding one means having Anthropic approve their user profile, the API record that identifies their requests. This is the path for a promptable offering under Enterprise Frontier Safeguards (EFS), which is in beta for customer traffic.